`default_headers` works at the client level in the Claude Python SDK, while `extra_headers` works on a single request. Either can carry `anthropic-workspace-id`, the header that a Developer API key scoped to the organization must send on every Claude API request.

```python
# Every request from this client
workspace_client = Anthropic(
    default_headers={"anthropic-workspace-id": "wrkspc_01AbCdEfGhJkLmNpQrStUvWx"},
)

# One request only
client = Anthropic()
message = client.messages.create(
    model="claude-opus-5-6",
    max_tokens=1024,
    messages=[{"role": "user", "content": "Hello, Claude"}],
    extra_headers={"anthropic-workspace-id": "wrkspc_01AbCdEfGhJkLmNpQrStUvWx"},
)
```

Replace the sample `wrkspc_` value with your own workspace's ID.